# Handover note: inheriting a Claude Enterprise spend automation

You are taking over scripts that watch and adjust member spend in our Claude Enterprise organization. They use the Spend Limits API, which is offered to Claude Enterprise organizations and not to Claude Platform (Claude Console) organizations, along with the cost endpoint of the Usage and Cost Analytics API. Here is what to know before editing them.

**The key.** All the scripts share a single Enterprise Admin API key. It holds `read:spend_limits` for the Spend Limits API's `GET` calls, `write:spend_limits` for its `POST` and `DELETE` calls, and `read:analytics` for the cost endpoint. Scopes are picked by the organization's primary owner at the moment the key is created, so that is the person to involve when a script starts calling another API.

**The order of calls.** Cost comes first. That endpoint totals the organization's spend over a date range and can break it down by member, which tells us whom to examine. Only then do we ask `GET /v1/organizations/spend_limits/effective` which cap governs each of those people.

**The numbers.** Money travels as a decimal string in minor units on both APIs. A limit of `"75000"` in USD is 75,000 cents, or $750. For cost data, read `cost.currency` on the row to learn what `cost.amount` is a minor unit of.

**The pages.** Neither API should be assumed to hand back the whole organization in one response. Each one paginates with an opaque cursor. Every list call in our scripts names a `limit`, and every script continues until the last page has been read. Keep both habits in anything you add.